**Support ticket thread ID on a traced Claude request (PHP)**

*Helpdesk app, Anthropic PHP SDK, OpenTelemetry already running. Each ticket thread has an ID like `conv_42`. Does it go in `messages`, or somewhere else?*

Somewhere else: the request options. Leave `maxTokens`, `messages` and `model` as they are and add a `requestOptions` argument whose `openTelemetry` entry sets `conversationId`.

```php
$message = $client->messages->create(
    maxTokens: 1024,
    messages: [['role' => 'user', 'content' => 'Draft a reply to this ticket']],
    model: 'claude-opus-5-6',
    requestOptions: ['openTelemetry' => ['conversationId' => 'conv_42']],
);
```

The value is the OpenTelemetry conversation ID for that one request. Because it's passed with the call and not with the client, the next `$client->messages->create()` can supply a different thread's ID through its own `requestOptions`. Keep both levels of nesting, with `conversationId` inside `openTelemetry`.